Say Claude requests three tools in one Claude API response, and two finish quickly while the third, a long database search, takes much more time. All results belong in a single `user` message. There is an arrangement in which that message holds the two finished results plus a running result for the search, and the search's outcome is delivered in a later message. That arrangement applies when the application uses async tools.